**Q: I've administered Claude for Government for a while, and I've always told people that Chat in Claude Desktop asks before running a shell command, whatever the approval settings say. Still true?**

No. Claude for Government release 2026.09.22.1 updated the help text for two settings on the Config page, **Require approval for each command** and **Require approval for each fetch**, to spell this out. The updated text said that, with these settings off, Chat and Cowork fetch pages and run shell commands without asking. For Chat's shell commands, that behavior was new since Claude Desktop 2.110.0, which may be why your memory differs. If you are relying on members being asked first, review both settings on the Config page rather than assuming that Chat prompts on its own.